The `/compliance-check` command in Anthropic's Legal Productivity Plugin reviews a proposed action, feature, campaign or business initiative, and its skill file offers three tips for describing it. Be specific: "We want to email all our users" is better than "marketing campaign." Include the geography, since compliance requirements vary by jurisdiction. Mention what personal data is involved, which drives most compliance requirements. The description is passed as the command's argument:

```
/compliance-check $ARGUMENTS
```